Lucía manages a marketing team that relies on an automated assistant to draft campaign briefs. Some drafts are good and some miss the mark. She asks how the assistant could get better over time, and how she could measure whether each attempt met her bar.

The Claude Marketplace listing for Gumloop, an AI agent platform, describes a feature called "Self improvement" with two parts. The first concerns the agents: by Gumloop's account, they review their runs and improve how they work. The second concerns the people in charge, who can score runs against the standards they set. For Lucía, that means she defines what a good brief looks like and scores the agent's runs against that definition. The standards come from her, while the review of past runs is something the listing says the agents do themselves.